**Q: I'm adding a custom connection to a Claude Tag access bundle. Does allowing a host always mean allowing everything on it?**

It doesn't have to. The Claude Code 2.1.290 release (October 5, 2026) added a field called Path prefixes, which appears when you create a custom connection in an access bundle. Fill it in and the connection's allow rule can cover only those paths instead of the whole host. The field is optional, so you can still create a connection without it. Use it when Claude needs only part of a host.